**Catching documents by person, period and vocabulary**

Who a document names, who wrote or received it and when, and which words it uses can each flag it in an internal investigation. A mention of the complainant, the respondent or a witness already named in the log is one trigger. Authorship or receipt by a party within the key conduct timeframe is another. The third is a keyword tied to the allegation type, drawn from a list that starts with intake and earlier log entries and grows as new terms emerge from accounts. These are pull criteria 1, 2 and 3 in the internal-investigation skill of Anthropic's claude-for-legal employment-legal plugin.